**Q: My draft Deny against long-term Bedrock API keys lists our Claude model ARNs as the resource. Good? And will it end new keys being made?**

Change the resource, and don't expect it to stop generation. An Amazon Bedrock API key is a bearer token, and a policy that blocks the long-term type has one Deny statement for each endpoint. In every statement, `Resource` is `*`, and a `StringEquals` condition requires the endpoint's key to equal `LONG_TERM`. That key is `bedrock-mantle:bearerTokenType` for `bedrock-mantle`, the endpoint of Claude in Amazon Bedrock, and `bedrock:bearerTokenType` for `bedrock-runtime`.

The policy takes effect on use only. People can still generate long-term tokens under it. Policies that control generation are separate, and the Amazon Bedrock User Guide covers them.